Appointment reminders for a dog-grooming salon are personalized by Claude in a Ruby app. The contractor who maintains it wants to see every model request as it happens and is unsure whether to add the gem or update it.

The Anthropic Ruby SDK can emit OpenTelemetry spans, records of single operations, one for each request it sends. Tracing setup starts from the latest gem, and the `Gemfile` determines the command. If `anthropic` is already listed, update it:

```bash
bundle update anthropic
```

If it is not listed yet, add it:

```bash
bundle add anthropic
```

The salon's app already depends on the gem, so the update command is the right one. It has never used the OpenTelemetry SDK, so the contractor also installs that, with a console exporter for printing spans:

```bash
bundle add opentelemetry-sdk
```